**Q: I study a fundamental biological mechanism, and the reviewers keep writing "How widely will this be used?" What's going on, and how should I respond?**

Those reviewers are evaluating basic science with technology metrics. Breadth of use is an axis for technology development, while basic science is scored on how much was learned and how general or fundamental the object of study is. The Optimization Function Selection reference in the scientific-problem-selection skill, from Anthropic's bio-research plugin, lists this as a common mismatch and advises framing the work explicitly as basic science. It suggests leading with this template: "This updates our understanding of [fundamental process], which is conserved across [many systems]."